# Self-test: Claude thinking in Go, four questions with answers

Each question concerns thinking, Claude's internal reasoning, configured through the `Thinking` field of `anthropic.MessageNewParams` in the Anthropic Go SDK.

**1. You start a project on Claude Sonnet 4.6. Which thinking mode should you choose?**
Adaptive thinking. It is recommended for Claude 4.6+ models, meaning Opus 4.6+, Sonnet 4.6+ and Fable / Mythos 5/5.1/5.2. Claude determines dynamically whether to think and for how long, and the `effort` parameter gives you cost-quality control alongside it.

**2. A service on a pre-4.6 model uses `MaxTokens: 2048`. Which budgets are legal for `anthropic.ThinkingConfigParamOfEnabled(N)`: 1000, 1024, 2047, 2048?**
Only 1024 and 2047. That helper is how older models enable thinking, and its budget must be at least 1024 while staying strictly below `MaxTokens`.

**3. Which of these succeed on Claude Sonnet 5.6: (a) `Thinking` unset, (b) the adaptive union (`OfAdaptive`), (c) `OfDisabled`, (d) `ThinkingConfigParamOfEnabled`?**
Options (a) and (b) succeed and are equivalent, because thinking is always on. Option (c) returns a 400 error at every effort level, and (d) returns a 400 as well. Claude Opus 5.6 and Claude Opus 5.5 follow the same rules.

**4. Write a loop that collects reasoning and answer text separately from `resp`, the result of `client.Messages.New`.**

```go
var reasoning, answer []string
for _, block := range resp.Content {
    switch b := block.AsAny().(type) {
    case anthropic.ThinkingBlock:
        reasoning = append(reasoning, b.Thinking)
    case anthropic.TextBlock:
        answer = append(answer, b.Text)
    }
}
```

The field names differ by type: `Thinking` on thinking blocks, `Text` on text blocks. Thinking blocks precede the text block, so code should switch on the type and not assume that the first block holds the answer.